Every quarter a solar installer revises its site-assessment procedure, which lives in a repository as instructions plus a sizing script. The platform engineer wants the release pipeline to push each revision to Claude Platform, and to retire procedures that are no longer used, without anyone doing it by hand.

The procedure is a custom Agent Skill: a developer-supplied folder of instructions, scripts, and resources that extends Claude. Custom Skills are uploaded and managed through the Skills API. Its reference comes in two parts. The Skill management API reference covers CRUD operations (create, read, update, delete) for Skills. The Skill versions API reference covers version management, which is the part relevant to quarterly revisions.

Using the Skill happens elsewhere: a Messages API request lists it in `container` with `type` set to `custom` and includes the code execution tool. Anthropic's pre-built Skills need no upload, since Anthropic maintains them.